**SOLO mode tunnel repair in Agent Battle**

SOLO mode in Agent Battle (anthropics/cwc-workshops) uses a tunnel with a public hostname. When that tunnel is unreachable, the `cwc-fix` command re-mints it by deleting `/tmp/cf-tunnel-8888.log` and running setup again. The public hostname changes as a result, which moves the agent's MCP URL, so `.agent_cache.json` has to be deleted too.

```bash
rm -f /tmp/cf-tunnel-8888.log && ./setup.sh
rm -f .agent_cache.json
```